A tax-software vendor has built a thin client library that its in-house teams use to call the Claude API, and QA wants one test that reveals whether the library quietly edits conversations. The setting for that test is `prefix_mismatch_behavior`, set to `"error"`.

The reason lies in preserved thinking. On models that have it, such as Claude Opus 5.6 or Claude Haiku 5.5, a change to the system prompt, the tools or an earlier message can invalidate the thinking that follows. The request then fails the prefix check, and it can get a 400 error. With `"error"`, every model with preserved thinking returns that error, whichever one a team has picked.

QA sends multi-turn conversations through the library with the setting on. A prefix-check 400 on a history that the test itself never altered points to a rewrite inside the library.